A file ID plus a path makes a file mount for a new Claude Managed Agents session. The ID comes from an earlier upload, and the path, `/data.csv` here, says where the file is mounted. PHP code lists the pair under `resources` when it creates the session, next to the agent, the environment and the `asyncTools` setting. The pair is expressed with `BetaManagedAgentsFileResourceParams` from `Anthropic\Beta\Sessions`, shown for PHP SDK 1.0.0+ (older releases need `type:` on most `::with()` calls).

```php
use Anthropic\Beta\Sessions\BetaManagedAgentsFileResourceParams;

$mount = BetaManagedAgentsFileResourceParams::with(fileID: $file->id, mountPath: '/data.csv');

$session = $client->beta->sessions->create(
    agent: $agent->id,
    environmentID: $environment->id,
    asyncTools: ['type' => 'enabled'],
    resources: [$mount],
);
```